`enum` and `const` string values returned through structured outputs on Claude Mythos Preview and models at version 5.5 or lower should be compared case-insensitively in application code. Capitalization isn't guaranteed on these models, and that is true of JSON outputs and of strict tool use (tools with `strict: true`) alike. The schema needs matching care: avoid enum values that differ from each other only in capitalization.